Over a screen share, two colleagues at a textile importer click the same Claude Console link and see different organizations. One of them, who builds the internal customs-paperwork assistant, is about to begin the safeguards setup and wants to be sure she is in the right place.

The link isn't broken: a Claude Console link opens in whichever Anthropic organization the browser is signed in to. For Enterprise Frontier Safeguards (EFS), in beta on Claude Platform on AWS, she signs in before following any such link. She goes to the **Claude Platform on AWS** service page in the AWS Console, selects **Admin**, and clicks **Sign in**. That route also gives her the Admin role in the Claude Console, which EFS setup requires.